**Did Claude Code remove the `/extra-usage` command? I keep seeing "usage credits" in the CLI now.**

No, it was renamed, and the old name still works. Claude Code 2.1.144 changed the term "extra usage" to "usage credits" across the CLI's text. Along with the wording, the slash command `/extra-usage` became `/usage-credits`. The changelog for that release notes that the previous command name continues to function, so typing `/extra-usage` out of habit was not broken by the rename. The new name, matching the CLI copy, is `/usage-credits`.